If a pitch slide has a "Definition" box beside a "Scope Rationale" box, the two need the same font size because they occupy the same level of the slide's hierarchy. That also holds for "Segments Included" and "Segments Excluded", for bullets in the left and right columns, for every block label and for every section header. Inside a section, bullets share one symbol, one size and one indent. Anthropic's pitch-deck skill, in the financial-services GitHub repository, states these as MUST rules.